**Questions and answers: making a Claude app faster with an eval in hand**

*We already hill-climb for quality. Can the same loop cut latency?*

Only in part. Hill-climbing on an eval means running a fixed set of cases, changing one thing in the app, re-running, and repeating. For latency, the better starting point is a dedicated search that measures model, effort and thinking together, picks the best of those configurations, and tries the remaining changes on them in combination. A loop that makes one change per round has no way to test combinations like that.

*So what is the loop still good for?*

Two things. It keeps saved state, and it is the right tool for climbing prompt-text changes after the search has fixed the model and the effort level.

*Does "quality within noise of baseline" still decide whether a change is acceptable?*

Not if the user named a quality bar for the latency work. That bar governs. "Within noise of baseline" matches it only in the case where the user gave no bar. More broadly, the latency rules win wherever they differ from the loop's: the tasks set aside for the latency work stay set aside, and its final re-run still happens.

*Can we turn concurrency all the way up so the rounds finish sooner?*

Not for runs whose timings you intend to use. Timed runs hold concurrency at a fixed value instead of the maximum.